An open-source terminal tool that explains shell commands lets users pick how they reach Claude. A contributor proposes a `--us-only` flag and needs to know which backends can honor it with one request field.

The field is `inference_geo`, which sets where model inference runs on Claude 4.6 and later models. It is available on three backends: the first-party Claude API, Claude Platform on AWS, and Claude Models on Google Cloud (Anthropic managed). On those, the flag can send `inference_geo: "us"`.

It is not applicable on Amazon Bedrock or Claude Models on Google Cloud (Google managed), where the endpoint URL or inference profile determines the region. It is also not applicable on Claude in Microsoft Foundry, where deployments hosted on Azure can use the US Data Zone Standard deployment type. The OpenAI SDK compatibility endpoint does not offer the parameter at all.